**Continuing a sailing itinerary without handling the token**

A sailing-route planner manages its message threads with the Claude SDK's thread helper. When a long itinerary pauses, the developer starts writing code to attach the continuation token to the next call by hand.

That code is unnecessary. For requests that enable Resumable Messages, the beta (header `resumption-2026-10-08`) in which a paused turn continues from a token, the thread helper sends the token itself. The application only has to trigger the next step, in one of two ways. It can create a new tool runner on the same thread, or it can send a request that contains no messages. Either one resumes the paused itinerary, and neither needs a filler prompt from the sailor.